# The tool set of the FreshBooks connector for Claude

The Claude marketplace listing for the FreshBooks connector names 20 tools. Each name has a group prefix, two underscores and an action. The prefixes sort the tools into three groups: accounting-reports, accounting and business-profile.

## The accounting-reports group

Five tools are named for financial reports:

```
accounting-reports__get_balance_sheet_report
accounting-reports__get_general_ledger_report
accounting-reports__get_profit_and_loss_report
accounting-reports__get_revenue_by_client_report
accounting-reports__get_trial_balance_report
```

## The accounting group

The accounting group is the largest, with fourteen tools. Six of them have an action that begins with "get", covering a client, an estimate, an expense, an invoice, a payment and a recurring template:

```
accounting__get_client
accounting__get_estimate
accounting__get_expense
accounting__get_invoice
accounting__get_payment
accounting__get_recurring_template
```

The other eight have an action that begins with "list". Their names refer to clients, credits for a client, estimates, expenses, invoices, items and services, payments and recurring templates:

```
accounting__list_clients
accounting__list_credits_for_client
accounting__list_estimates
accounting__list_expenses
accounting__list_invoices
accounting__list_item_and_services
accounting__list_payments
accounting__list_recurring_templates
```

## The business-profile group

A single tool makes up the third group:

```
business-profile__list_businesses
```

## Counting the total

Five report tools, six accounting "get" tools, eight accounting "list" tools and one business-profile tool add up to the 20 tools on the FreshBooks listing. The report group uses a hyphen in its prefix (accounting-reports), as does business-profile, while the words inside each action are joined with single underscores.